**Q: Which systems does alts-brief in Claude for Financial Advisors read, and what data comes out of them?**

The alternative-investments book comes from three alts platforms: iCapital, Addepar and CAIS. From them the alts-brief skill pulls positions, NAV (net asset value) vs. commitment, called and unfunded amounts, contributions, distributions, subscriptions, redemptions and lockups. It also takes the performance measures IRR, TVPI, DPI and RVPI, using the platform's own figures.

That alts book is then set beside the liquid book and the IPS (investment policy statement) target, which come from the portfolio platform: Orion Connect, Addepar or Envestnet. Addepar is the one name that appears on both lists.